**Q: What kind of thing belongs in Claude Tag's channel instructions?**

Channel instructions are rules a person writes for a channel, and Claude Tag reads them in every new thread. Use them for what must hold each time: the channel's purpose, what to pick up without being tagged, when to reply, tone and length, which sources to answer from, where to file things, and who to escalate to. A bug triage channel might include lines like these:

```
This channel triages customer bug reports for the billing service.
Keep replies under six lines; link to logs rather than pasting them.
File confirmed bugs in the tracker with the label from-chat.
```

Claude follows instructions closely, but they are guidance and not a hard lock, so anything that must never happen needs a setting or an access control.